**Claude Tag settings: three places to edit, and the later change wins**

Claude Tag settings control how Claude behaves as a teammate in Slack. They can be changed through the Claude Tag API (beta, Claude Enterprise organizations only), in claude.ai, or in Slack. None of the three origins takes priority over the others. When one setting is changed twice, the more recent change is the one that holds. A value written by the API can therefore be replaced when a person later edits the same setting by hand.